**Troubleshooting: "My Claude plan and my Claude Console login share an email, but I haven't received my API credits"**

*Symptom.* You have a Claude account on the Max or Team plan. You signed in to the Claude Console, where Claude API access is provided, using the same email address as that Claude account. You expected the plan's monthly Claude API credits to be claimed as a result.

*What you did correctly.* Reusing the address is the approach Anthropic's Help Center suggests: sign in to the Claude Console with the email you use for your Claude account.

*Likely cause.* A Claude account and a Console account operate independently, and a shared email address does not change that. The monthly Claude API credits included with Max and Team have their own claim step, which is linking a Claude Console organization to the plan.

*What to check.*

- **Your plan.** A Claude account is on the free, Pro, Max, Team, or Enterprise plan, and each of the five can exist alongside a Console account under one email. The monthly API credits described here are included with Max and Team, so verify that your Claude account is on one of those two.
- **The link.** Find out whether a Claude Console organization has been linked to your plan.

*Fix.* If you are on Max or Team and no organization is linked, link a Claude Console organization to the plan to claim the credits.